**Q: New to this. When an asset-comps report mentions a clinical trial, how should it be referenced, and where should the results link if the trial hasn't been published?**

The asset-comps writing style guide in anthropics/life-sciences calls for the NCT number, the trial's ClinicalTrials.gov identifier, as a clickable link, plus the trial name or acronym if one is available:

```markdown
Phase 3 [[TRIAL] trial (<NCT ID>)](https://clinicaltrials.gov/study/<NCT ID>)
```

For results, the link target depends on what exists. Results link to the publication if they have been published, and to ClinicalTrials.gov if they are posted there. A company press release is linked if it is the only source. An unpublished trial's results therefore point to the registry posting or, failing that, the press release.